`starting_date` is the required query parameter of Get Activity Summaries (`GET /v1/organizations/analytics/summaries`), the Claude API endpoint that gives Claude Enterprise organizations daily activity figures through a `read:analytics` key. It takes a UTC date written as YYYY-MM-DD and marks the first day of the range, which is included in the results. The earliest value allowed is 2026-01-01.

```
GET /v1/organizations/analytics/summaries?starting_date=2026-02-01
```